Ninety percent of post-call administrative work handled automatically, with accuracy that customers called near-human, is one result reported for an AI sales platform built on Claude. A second reported result is measured per person: 10+ hours a week saved for every rep on manual tasks. Both numbers belong to Attention, a company whose AI agents automate sales administration, and both appear in the customer case study that Anthropic published about it.